**Q: I wrote one long article and now need versions of it for several channels. Can Claude handle that, or do I need to rewrite each from scratch?**

Claude can handle it. Claude Academy lists this as a task to try, under the name "Adapt content across platforms." Claude takes one piece of content and transforms it into multiple formats, each adapted for a different platform and audience.

In your case the article is the single starting piece. Give it to Claude, name the platforms and audiences you want to reach, and ask for a format suited to each of them.